**Worked example: querying converted leads and won deals with SOQL**

Suppose an agent using the salesforce-api skill from Anthropic's claude-tag-plugins repository is asked which leads became deals. It needs two sObjects (Salesforce object types) and SOQL, the query language that the Salesforce REST API runs at `GET /query`.

The skill's reference gives `Lead` the common fields `FirstName`, `LastName`, `Email`, `Company`, `Status`, `LeadSource`, `Rating` and `OwnerId`, and four that concern conversion: `IsConverted`, `ConvertedAccountId`, `ConvertedContactId` and `ConvertedOpportunityId`.

```
SELECT LastName, Company, LeadSource, ConvertedOpportunityId
FROM Lead
WHERE IsConverted = true
```

The second query reads `Opportunity`, whose common fields are `Name`, `Amount`, `StageName`, `CloseDate`, `Probability`, `Type`, `LeadSource`, `AccountId`, `OwnerId`, `IsClosed`, `IsWon` and `ForecastCategory`.

```
SELECT Name, Amount, CloseDate, Account.Name
FROM Opportunity
WHERE IsWon = true
```

Here `Account.Name` is a one-level parent traversal from `AccountId`, and SOQL permits 5 such levels. Product-level detail sits on `OpportunityLineItem`, which has `OpportunityId`, `Product2Id`, `PricebookEntryId`, `Quantity`, `UnitPrice` and `TotalPrice`.

Several hard limits apply as the queries grow. Subqueries nest up to 5 levels, where older API versions allowed 1. `OFFSET` stops at 2000, and a query using `FIELDS(ALL)` or `FIELDS(CUSTOM)` may have a `LIMIT` no higher than 200. If the agent filters on a long `Id IN (...)` list, length matters too. SOQL text may reach 100,000 characters, yet the URI and headers together cannot exceed 16,384 bytes, and the encoded `q` parameter is counted in that total. The reference's advice for very long SOQL is a Bulk API 2.0 query job, which accepts the query in the POST body.